"What could I connect to?" and "What is open right now?" are separate questions in the experimental `mcpdo` client for Model Context Protocol (MCP) servers. The live state sits in the `mcpdod` daemon and is shown by the `connections/*` commands, such as `mcpdo connections/list`. The saved entries sit in the catalog file on disk, where `mcpdo servers/list` and `mcpdo servers/show <name>` read them.